**Q: After Claude creates a Zoom Doc through the Zoom plugin, I'd like to show people a link to it. My hunch is that I shouldn't assume the link will always be there. Right?**

That caution is sound. The zoom-mcp skill in the partner-built Zoom plugin, in Anthropic's knowledge-work-plugins repository, gives a verified result shape for `create_file_with_content`: successful calls return `file_id` and `file_link`. It then qualifies what you will see. Clients can be expected to expose at least the created file ID, and in practice they often expose a direct Docs link too. The skill's instruction is: "Always parse the actual response you receive from the MCP client." So check whether your client's response includes the link before you display it.